**Which ID goes in the URL when blocking a connector?**

*I have a Connector Request in hand. What value from it do I put in the path of Set Connector Request Block?*

Take its `directory_connector.id`. The path parameter `directory_connector_id` in `POST /v1/organizations/connector_request_blocks/{directory_connector_id}` is a string holding the ID of the connector's listing in the connector directory. You can recognize it by the prefix `mcpd_`. The same ID appears as `directory_connector.id` on both Connector Requests and Connector Request Blocks (the records that stop members from asking for a connector), so either object gives you the right value. The endpoint is part of the Claude API's Connectors API, which is in beta and available to Claude Enterprise organizations only.